**Q: Users of my support app paste screenshots of error dialogs. Do I have to run OCR myself before Claude can help with them?**

You can send the screenshot itself. Vision is the Claude Platform feature that lets Claude read and analyze images you send to it, so an image of an error dialog is something Claude can work from directly.

Vision is classed as a platform feature, meaning one that works across the Claude Platform's APIs. That label doesn't tell you every place it is available, though. The Vision feature's own page says where you can use it, so check there for the API your support app is built on before you ship.